"If a reply comes out wrong, can't we just fix it next time?" asks the owner of a two-bay auto repair shop, who wonders why Claude waits for his approval before posting answers to customer reviews.

The gotchas file of the review-reputation skill, part of Anthropic's Small Business plugin, says that posting a response without approval cannot be undone. It describes a review response as permanent, public, and attributed to the business owner by name. Every future customer who finds the review also reads the response beneath it. In the file's words, "There is no version of 'we'll fix it next run' that undoes it." For that reason the skill tells Claude to show the owner each draft beside the review it answers and to get a yes on that one before posting.